`Anthropic::BetaRefusalFallbackMiddleware` lets the Anthropic Ruby SDK retry a refused request on a fallback model by itself. It is a beta class meant for providers that lack server-side support for refusal fallbacks. Register it through `middleware:` when creating the client, give it the fallback model's ID as that provider writes it, and omit the `fallbacks` parameter from requests. Here `provider_model_id` holds that ID.

```ruby
client = Anthropic::Client.new(
  middleware: [Anthropic::BetaRefusalFallbackMiddleware.new([{model: provider_model_id}])]
)
```